**My backend keeps rejecting tool calls that Claude made. Isn't Claude supposed to follow the schema I gave it?**

It usually does, but in the Messages API nothing enforces a tool's `input_schema` by default. Now and then a call arrives with the string `"2"` where your schema asked for the integer `2`, or with a required field missing, and your backend refuses it.

Strict tool use is the fix. Add the flag `strict: true` to the tool definition, along with `"additionalProperties": false` on every object in its schema, and the input Claude writes will match that schema. As of October 2026, three exceptions remain: a refusal, a response cut off at `max_tokens`, and an `enum` or `const` string returned in different capitalization.